Expenses and invoices each have their own set of tool names in Claude's connection to Harvest. For expenses there are `list_expense_categories`, `list_expenses`, `get_expense` and `create_expense`. For invoices there are `list_invoices`, `get_invoice` and two creation tools, `create_invoice` and `create_invoice_from_tracked_time`. All eight appear in the tool list of the Harvest plugin in the Claude marketplace.